**Our service account is already a developer in a workspace and I'd like to make it an admin. I assumed I'd have to remove it and add it back. Is that so?**

Removal isn't needed. When a service account already holds an explicit membership in the workspace, the Claude API's beta method Add Workspace To Service Account overwrites its `workspace_role` with whatever your request supplies. Call `POST /v1/organizations/service_accounts/{service_account_id}/workspaces`, using an OAuth access token with the `org:admin` scope, with a body like this:

```json
{
  "workspace_id": "workspace_id",
  "workspace_role": "workspace_admin"
}
```

Keep this in mind for automation: a script that re-adds an existing explicit member as `workspace_user` will replace the `workspace_admin` role it had before.